An archivist's cataloguing agent saves progress notes, and a few turns later it acts as if it no longer knows what it wrote. The developer who supports her notices that this started once old tool output began being removed automatically.

The cause fits a known interaction in the Claude API. Tool-result clearing drops old tool results, and the memory tool, which stores notes in `/memories`, is itself a tool. Setting `"exclude_tools": ["memory"]` on the `clear_tool_uses_20250919` edit prevents memory reads and writes from being cleared. Without it, the agent could lose track of what it just saved. The Python edit from the Claude Cookbook (March 20, 2026), sent with the betas `context-management-2025-06-27` and `compact-2026-01-12`, uses demo-tuned numbers:

```python
{
    "type": "clear_tool_uses_20250919",
    "trigger": {"type": "input_tokens", "value": 200_000},
    "keep": {"type": "tool_uses", "value": 6},
    "clear_at_least": {"type": "input_tokens", "value": 30_000},
    "exclude_tools": ["memory"],
}
```